Claude Models on Google Cloud (Google managed) lists multilingual support for all Claude models through the Messages API alone. Multilingual support is Claude's capability to process input and generate output across many languages. The similarly named offering, Claude Models on Google Cloud (Anthropic managed), has one more entry: it lists Managed Agents as well as the Messages API, each Available for all models. The label in parentheses, Google managed or Anthropic managed, identifies which set of listed APIs applies.